**Q: Could you show me an actual verdict from a `hillclimb` run? I'd like to see what "kept" is based on.**

This is part of the status line from Anthropic's first tau2-bench retail search, where the Claude API skill's `hillclimb` command kept `low` effort on Claude Opus 5:

```
two runs held-out 42 and 46, mean 44.0 >= floor 43; cost mean $0.1187 <= gate $0.1208; mechanism confirmed (output tokens -34% with calls flat)
```

Three checks passed together. On the 57 held-out tasks, which the search never read, two runs averaged 44.0 passes against a minimum of 43. Mean cost per task came in under the cost gate. Output tokens fell 34% with the call count unchanged, matching the predicted mechanism. A three-run confirm after the search scored 77.8%, against 76.0% at the default effort.